A warehouse software developer gave an agent a stock-lookup function that runs in his own application. The lookup has finished, sometimes with a database failure, and he needs to hand the outcome back and tie it to the right call.

In Managed Agents sessions on the Claude API (beta), the client provides that outcome with a `user.custom_tool_result` event. The `custom_tool_use_id` field holds the id of the corresponding `agent.custom_tool_use` event, which the agent emitted when it called the custom tool. The optional `is_error` boolean says whether the execution resulted in an error:

```json
{
  "type": "user.custom_tool_result",
  "id": "<event id>",
  "custom_tool_use_id": "<agent.custom_tool_use event id>",
  "is_error": true
}
```

A `session.status_idle` event's `stop_reason.event_ids` can also list the call's id, but that idle event can come much later, or never.